Gabriel, a stage lighting technician, wants to nudge a projected animation during rehearsal, making it denser or slower, without touching code and with a way back if he goes too far.

The parameter controls required by the algorithmic-art skill in anthropics/skills cover this. A parameter is an adjustable value in the generative algorithm. For the HTML artifact Claude builds, the skill requires sliders for numeric parameters such as particle count, noise scale and speed, and color pickers for palette colors. Changes must update in real time, so the picture responds as a control moves. A Reset button restores the defaults.

The skill adds that all parameters must have UI controls. Any setting the piece defines as a parameter should therefore be reachable from the interface, and Reset returns Gabriel to the starting values.